**I've got one tool working with Claude on Bedrock. How much work is it to add more?**

Very little, once the first tool runs. The Claude Academy course "Claude with Amazon Bedrock" reduces it to two edits in its Python project. First, put the new tool's JSON schema (the description of its parameters) into the `tools` array that goes to Claude. Second, add a branch for the tool's name in the routing function that executes tools, called `run_tool` in the course. For the course's reminder tool, `set_reminder_schema` joins the array and this branch joins `run_tool`:

```python
elif tool_name == "set_reminder":
    return set_reminder(**tool_input)
```

Both steps assume the function and its schema are already written. The course supplies them pre-built.